**Lining up the same control across organizations**

*Hi all! I pull Security posture results from the Compliance API for three linked organizations and want one row per control. Are the control IDs org-specific? If so, I figured I'd join on the label, like "Single sign-on (SSO)".*

Join on `id`. A control's `id`, such as `sso_enabled` or `directory_sync_enabled`, is the same for every organization and never changes, so it works across organizations and across time.

The label that you quoted is `display_name`, which is English display text whose wording can change. The same warning covers `current_value` and `desired_state`. Show those three fields to people, but don't build joins or conditions such as `current_value == "On"` on them. For a value that code can compare, look up the control's `setting_name` in the organization's effective settings.